To see how much work is waiting in a self-hosted Claude Managed Agents environment, and how many workers are polling for it, query the work queue statistics. Three interfaces offer this beta call, which is authenticated with `x-api-key` and carries the `managed-agents-2026-04-01` header:

```
CLI:  ant beta:environments:work stats
REST: GET /v1/environments/{id}/work/stats
SDK:  client.beta.environments.work.stats(environment_id)
```

Here `{id}` and `environment_id` both stand for the environment's `env_...` ID, and the SDK method is named `stats`.